**`terraform providers lock` in the Claude apps gateway AWS example**

`terraform providers lock` is a step that the README of the Claude apps gateway AWS Terraform module (anthropics/claude-code) recommends running once in your copy, for five platforms:

```bash
terraform providers lock -platform=linux_amd64 -platform=linux_arm64 \
  -platform=darwin_amd64 -platform=darwin_arm64 -platform=windows_amd64
```

Afterwards, commit `.terraform.lock.hcl` and drop its line from `.gitignore`. The module's `versions.tf` pins providers by range only, so with no committed lock the registry serves the newest in-range build. A platform-complete lock gives hash continuity across machines and CI, and it makes provider upgrades reviewable diffs.